Nobody at the broadband provider has settled how its plan-selection assistant should be built. The team wants to try each implementation side by side on one model platform, and the infrastructure group has mentioned that traffic may later need to go through a proxy it operates.

For the comparison, the Claude API is the platform to use. Claude for commerce, Anthropic's open-source blueprint for shopping and merchant agents, implements each agent on three paths: the Messages API, the Claude Agent SDK, and Claude Managed Agents. All three run on the Claude API, so none is excluded from the trial.

The proxy narrows the field. Routing through your own gateway is an option of the Messages API and Agent SDK runtimes, while the Claude Managed Agents path runs on the Claude API. Should the proxy become a requirement, the team chooses between those two runtimes.